Privacy mode in Claude's Personal Finance beta hides balances, and on mobile the user can bring them back while the mode stays on by unlocking the device's security check. On iPhone the unlock is Face ID or the user's passcode. On Android it is the user's fingerprint or passcode. The Claude changelog described these unlock options on December 18, 2026.